Chen has inherited the Claude desktop rollout at a retail chain from a colleague who left only screenshots of the app's settings. Several labels mention blocking the app's reporting and background services, and he needs the matching identifiers to rebuild the setup.

These settings belong to the Telemetry & updates category of Claude Desktop on 3P (third-party deployments). The app names map to managed-configuration keys as follows:

- "Block essential telemetry" is `disableEssentialTelemetry`.
- "Block nonessential telemetry" is `disableNonessentialTelemetry`.
- "Block nonessential services" is `disableNonessentialServices`.
- "Organization UUID" is `deploymentOrganizationUuid`.

Essential and nonessential telemetry have separate keys, so Chen records each one individually. All four keys also work with the Admin Console. Unless a label in a key's entry says otherwise, he can use an MDM (mobile device management) profile, the local configuration file or a bootstrap server instead.